A game studio generates character dialogue with Claude from ECS tasks that run as the IAM role `inference-worker`. The developer wants one piece of configuration that says which role gets in, which Anthropic identity it acts as, and in which workspace.

That piece is a federation rule in Workload Identity Federation (WIF), where AWS workloads exchange STS-issued tokens to authenticate to the Claude API. An example rule:

```json
{
  "name": "prod-inference",
  "issuer_id": "fdis_...",
  "match": {
    "subject_prefix": "arn:aws:iam::123456789012:role/inference-worker",
    "audience": "https://api.anthropic.com"
  },
  "target": { "type": "service_account", "service_account_id": "svac_..." },
  "workspace_id": "wrkspc_...",
  "oauth_scope": "workspace:developer",
  "token_lifetime_seconds": 600
}
```

Here `issuer_id` points to the registered federation issuer, and `match` holds the role ARN and audience. The `target` names the Anthropic service account, while `workspace_id` names the workspace. This example sets the scope to `workspace:developer` and the token lifetime to 600 seconds. The values can be entered in the Claude Console wizard or sent to the Admin API.